For a music festival, an event-production company runs staging, catering, and crew agents together in a multiagent session, all calling a venue's MCP server. The venue's admin settings ask which callers to allow.

The company uses workload authorization grants in Claude Managed Agents (a request-only beta on the Claude API), so each agent calls the server as itself. Besides the issuer URL that identifies the organization, the venue may need one of two identifiers.

A list of agent IDs has to include every agent that calls the server in the multiagent session. An inline agent uses the identity of the session's agent. A workspace ID, taken from the workspace where the sessions run, covers all current agents there and any future ones, such as a parking agent added next season.

Once registration is done, the developer references the vault holding the `wag` credential at session creation, as with any other vault.